Two separate problems in the Enterprise Frontier Safeguards beta on Claude Platform on AWS can share one cause. The first is a workspace save that Anthropic refuses because Access Transparency, which records Anthropic personnel access to covered data, can't be enabled. The second is requests that lack a Transcript and might still lack one after the setting is switched on. Both can result from the Compliance API being off. Open the Compliance page in the Claude Console, verify its toggle ahead of any traffic, and leave it enabled.